Someone browsing the Claude marketplace for one plugin that keeps self-organizing notes alongside tasks, reminders and a calendar, and that also handles grocery lists, recipes and meal plans, watchlists, birthdays, and habits, will find that combination under the name Beckett. The marketplace page for it is claude.com/marketplace/plugins/beckett.